Every Friday, engineering lead Farid clears stale sessions from the Claude Desktop Code tab by hand. Most belong to merged pull requests or abandoned experiments.

Sessions can archive themselves. In **Settings > Code** or **Settings > Claude Code**, he turns on one or both settings:

- **Auto-archive sessions after PR merge or close** archives a session when its pull request merges or closes.
- **Archive inactive sessions** archives a session, including an SSH session, after the number of days without activity that he chooses.

Cloud sessions don't archive themselves, and Desktop usually waits while Claude is still working in a session. To exempt a long-running migration, Farid opens its menu in the sidebar and selects **Pin**, which keeps these settings from archiving it.

Work in a session's worktree, its isolated Git copy, can be lost on archiving, so he saves what he needs first.